`People.Read` is an optional read scope that lets the local Microsoft 365 connector for Claude Desktop search for people. The search resolves a name to a user before a Teams chat is started, and its results include each person's phone numbers, department, office, and company. A second optional scope, `User.Read.All`, adds each person's manager to those results. `User.Read.All` requires tenant-admin consent and Claude Desktop 19.9903.0 or later, and it has no effect without `People.Read`.